Priyanka maintains the proxy at a publishing house. It rejects any header value missing from a list she wrote by hand, and it tidies request bodies on the way through. She is about to offer editors newer models and very long manuscripts in one conversation.

Her proxy is the LLM gateway for Claude Desktop on 3P (third-party), and three requirements depend on the models in use:

- **Accept the 1M context header value.** This affects models that she marks as supporting 1M tokens.
- **Accept the per-turn control header value.** This affects messages on newer models, such as Claude Sonnet 5.5.
- **Forward request content unchanged.** This affects models with preserved thinking, where the provider ties each thinking block to the `system`, `tools`, and `messages` content before it.

She allows both header values and stops rewriting those three fields before rollout.